A Claude fast mode request that hits its rate limit can succeed a moment later without any retry code from the developer. Tokens under fast mode rate limits replenish continuously, so the delay announced in the `retry-after` header of a `429` response tends to be brief. The mechanism doing the work is the automatic retry built into the Anthropic SDKs, which pauses for that delay and resends the `speed: "fast"` request, two times at most under the default setting.